**Rate limits for the Files API and how to raise them**

The rate limit for file-related API calls on the Claude Platform is approximately 500 requests per minute. The figure is approximate, so code that uploads, lists, downloads or deletes files shouldn't treat it as an exact threshold. An organization that needs more capacity for the Files API can ask for a higher limit by writing to Anthropic sales at sales@anthropic.com.